A science teacher explains lessons in Hindi but uses English words for technical vocabulary, and she doubts that automated comments on her students' work could blend the two languages. Pratham dealt with this in its Anytime Testing Machine, which uses Claude to write personalized feedback on practice exams. According to Sravana Chandra, Pratham's AI Lead, "Given Claude's linguistic capabilities, it was readily able to handle feedback generation in a mix of Hindi and English, using English terms where relevant (such as for scientific terms) while keeping most of the text in Hindi." The feedback was therefore mostly Hindi, with English appearing where it was relevant. The Claude case study on Pratham counts this multilingual fluency as a key advantage for feedback generation.